`ant beta:sessions create` does more than register a session on the self-hosted Claude Managed Agents Docker Compose stack, which is for development. The new session takes a free worker, one of the 10 that run sandbox containers, at the moment it is created. The first message is not what triggers the claim. If the session never receives a message, it can hold on to that worker for as long as an hour.

```bash
SESSION_ID=$(ant beta:sessions create --agent "$AGENT_ID" \
  --environment-id "$ENVIRONMENT_ID" --transform id --raw-output)
```

Running this command ten times without chatting can therefore occupy the whole pool.